**96% of engineers coding with AI, pull request frequency up 60%**

A 96% share of engineers coding with AI and a 60% rise in pull request (PR) frequency are the figures offered to explain why orchestrating code, rather than writing it, had become one company's constraint. That company is Spotify. Both numbers appear in the description of the Code with Claude session "Coding is no longer the constraint: scaling DevEx to teams and agents at Spotify," given by Chief Architect & VP of Engineering Niklas Gustavsson.